**I see "Verified" on the Hostinger Connector plugin in the Claude marketplace. That label means Anthropic checked who the developer is, right?**

Yes. Verified is a developer tier shown on plugin listings in the Claude marketplace, and Hostinger Connector carries it. The marketplace defines the tier this way: "Verified plugins come from developers whose identity Anthropic has verified." The label is thus a statement about the identity of the developer behind the plugin. Hostinger Connector itself is the plugin that connects Claude to Hostinger's remote MCP server so that you can deploy, manage and monitor Hostinger services from Claude Code.